An agent that scouts wedding venues runs on Claude Managed Agents. Its builder is hunting for the switch that lets it look things up online, and also wants to limit it to certain listing sites and cap it at five lookups.

There is no switch to flip in this case. Web search belongs to the agent toolset in Managed Agents and is on by default as soon as that toolset is added. The site restriction is supported: domain lists go on the toolset's `web_search` entry, and so does `user_location`.

The cap is a different matter. Three settings are not available for web search in Managed Agents: `max_uses`, `citations` and `cache_control`. If a limit through `max_uses` is essential to the design, the Messages API offers it, set on a `web_search` tool in the request's `tools`.